**Which Go message-building code survives the v1 to v2 upgrade unchanged**

Upgrading Anthropic's Go SDK to v2 moves requests to Claude API version `2026-10-21` and splits the message type by role. That split leaves the serialized messages as they were, apart from a different key order in beta system messages. Message construction can also stay untouched if it goes through the SDK's helpers. The ones that behave as before are `NewUserMessage`, `NewAssistantMessage`, and `NewBetaUserMessage`, along with `ToParam` on both `Message` and `BetaMessage`.